The zoom-video-sdk-react-native skill, part of the partner-built Zoom plugin for Claude, draws a distinction in its core notes: "Video SDK sessions are not Zoom Meetings and use session tokens." A React Native app built on Zoom Video SDK therefore works with sessions rather than meetings, and the skill's Session Join Pattern page covers the tokenized join flow.